The manual `pushMessages()` pattern is the route for inspecting or replacing a tool's error content in the Claude API's PHP SDK. It is needed because the PHP tool runner, a beta helper that executes tools for Claude, does not currently expose tool results before appending them to the conversation. By default, the runner catches an exception thrown from a tool's `run` closure (the code that implements the tool) and sends it to Claude automatically as a tool result with `is_error: true`.